**`generate_message`: shared by the first call and the follow-up**

`generate_message` performs each Claude API request in Anthropic's Python customer support chatbot. It is called once for the customer's message and again after a tool result has been added to the history. Both calls receive the complete `session_state.messages` list and `max_tokens=2048`.

```python
response_message = self.generate_message(
    messages=self.session_state.messages,
    max_tokens=2048,
)
```

Inside, the method adds the model ID (`claude-opus-5-6`), the system prompt and the tool definitions:

```python
response = self.anthropic.messages.create(
    model=MODEL,
    system=IDENTITY,
    max_tokens=max_tokens,
    messages=messages,
    tools=TOOLS,
)
```